Moving a Claude API request from one code execution version to another means changing a single string. Going from `code_execution_20250825` to `code_execution_20260120`, which adds REPL state persistence and programmatic tool calling, looks like this:

```json
{"type": "code_execution_20260120", "name": "code_execution"}
```

The version lives in the `type` field. The `name` field stays `code_execution` whichever version you pick, since it can't be customized. On Claude Haiku 4.5 those two added features aren't available, so the newer versions behave like `code_execution_20250825` there.